Managed settings for Claude Code that exist on the Windows side can be carried over into WSL on that Windows system, a capability that arrived in release 2.1.118. WSL inherits them by way of a policy key. An administrator looking for the key will find it under the name `wslInheritsWindowsSettings`.